**An MCP server works in Claude Code but fails in the Office add-in**

Suppose an MCP server connects without trouble from Claude Desktop or Claude Code, yet its connector shows "Connection failed" in Claude for Excel, PowerPoint, Word, or Outlook on a third-party platform deployment. The desktop app and Claude Code skip a check that applies to the add-in's requests, so missing response headers go unnoticed there. That check is CORS, and the next step is to compare the server with the Claude for M365 CORS requirements for connectors.